`code-map.md` is one of the templates in the playground skill of the Playground plugin, found in Anthropic's claude-plugins-official GitHub repository at `plugins/playground/skills/playground/templates/code-map.md`. A playground is a self-contained HTML file with interactive controls, a live preview and a copyable prompt. The code map template applies when the playground visualizes codebase architecture, meaning component relationships, data flow, layer diagrams or system architecture, and adds interactive commenting so the user can give feedback on what is drawn.